**Limiting output from the replacement model**

Suppose a support bot on the Claude API relies on server-side fallback (beta) so that refusals are retried on another model, and its owner wants the replacement model to write less. The limit goes on that model's own entry in the `fallbacks` field, so it caps that one attempt. Two settings serve: `max_tokens` and `output_config.effort`. Either one restrains how much the fallback model writes.